TTFT, in the `/claude-api latency-optimize` workflow, means time to first output, and it also goes by the name time to first visible output. The metric measures the delay until Claude's first text or first tool call appears. Any thinking comes before that moment, so time spent thinking is part of the delay. TTFT is the best fit for an application in which a person watches the response stream.